For showing charts, data tables and dashboards in Claude, one marketplace plugin lists the tools `coeff_show_chart`, `coeff_show_data_table`, `coeff_list_dashboards` and `coeff_open_dashboard`. For working with data sources and queries, it lists `coeff_connect_data_source`, `coeff_describe_data_source`, `coeff_list_data_sources`, `coeff_query` and `coeff_fetch`. The shared prefix `coeff_` appears on all of the plugin's tools. That plugin, which answers questions about a company's business data, is Coefficient SuperAgent.